The protected-resource metadata of an MCP server, returned at `/.well-known/oauth-protected-resource`, names the server's authorization server. With backend OAuth calls routed through an MCP tunnel on Claude Platform (research preview), both of its values use tunnel hostnames, `mcp.` for the resource and `auth.` for the issuer:

```json
{
  "resource": "https://mcp.<tunnel-domain>",
  "authorization_servers": ["https://auth.<tunnel-domain>"]
}
```